The output limit of Claude Haiku 5.5 is 128k tokens, twice the 64k available on Claude Haiku 4.5. Any `max_tokens` value already in use stays valid after migration. One caution applies: thinking tokens count toward `max_tokens`. When the limit is small, Claude Haiku 5.5 can stop after a `thinking` block, before it has written any text, so low values deserve a second look.